# Requirements Check: Can the Browser Use Tool Run Our Web QA Suite?

A QA lead wants Claude to exercise a staging web application and lists six requirements. Each is checked against the browser use tool (`browser_toolset_20260801`) as launched on August 19, 2026.

1. **We run the browser ourselves.** Met. It launched as a client toolset that drives a browser hosted by the developer's application.
2. **Fill in the signup form without relying only on pixels.** Met. In addition to screenshot-and-click control, the tool read the page's accessibility tree, elements, forms, and tabs, and it offered element references and form input.
3. **Follow a link that opens a second tab.** Met through tab management.
4. **Notice when the export button downloads a file.** Met through download reporting.
5. **Attach an avatar image.** Possible, but file upload was opt-in, so the team has to enable it.
6. **Open the export in a desktop application.** Not met. The tool's scope was a browser viewport, not a whole desktop.

For the sixth item the lead considers the computer use tool. It left beta on the Claude API that same day as `computer_toolset_20260801`, with no beta header, `zoom` on by default, per-member settings in `configs`, and batch actions, meaning several actions in one turn. An older harness built on `computer_20251124` could keep running because earlier beta versions stayed available, though upgrading it would alter the request shape and tool handling.

Model choice was identical for both toolsets: Claude Fable 5, Claude Mythos 5, Claude Opus 5, Claude Sonnet 5, or Claude Opus 4.8. They reached the Claude API on August 19 and Google Cloud on August 20, 2026, with matching `tools` entries.